Republishing a Claude Cowork live artifact as a new artifact preserves access for people who already have its link. A live artifact is one made in Cowork before August 19, 2026. If it was shared earlier, the dialog used for republishing shows its existing link. Everyone holding that link sees the new version, so the owner has no new link to send out.